# Briefing: Streaming, Language and Telephony on Windows in the Zoom Meeting SDK

**Audience:** developers building a Windows app for a streamed, multilingual Zoom event that also takes H.323/SIP and phone participants.

**Basis:** the singleton-hierarchy guide in the Zoom plugin, published in Anthropic's knowledge-work-plugins repository.

**Platform limit.** Every feature named here is listed as Windows-only, and each is obtained directly from `IMeetingService`.

**Reaching the audience.** Live streaming is controlled through `GetMeetingLiveStreamController()`. Audience questions in a webinar go through `GetMeetingQAController()`.

**Language support.** Three distinct getters apply, and they should not be confused. `GetMeetingInterpretationController()` serves interpretation, `GetMeetingSignInterpretationController()` serves sign language, and `GetMeetingClosedCaptionController()` serves closed captions.

**Telephony.** H.323/SIP is reached with `GetH323Helper()`. Phone dial-in and dial-out are reached with `GetMeetingPhoneHelper()`.

**Control.** Remote control comes from `GetMeetingRemoteController()`, and UI control comes from `GetUIController()`.

**Timing risk.** The guide warns against caching controllers too early. When the client is not in a meeting, controllers return `nullptr`, so a pointer stored before `meetingService->Join(joinParam)` may be unusable. Its example of the mistake uses audio:

```cpp
// WRONG - cached before meeting joined
IMeetingAudioController* audioCtrl = meetingService->GetMeetingAudioController();
meetingService->Join(joinParam);
audioCtrl->MuteAudio(0, true);  // audioCtrl might be nullptr!
```

**Action.** Join first, wait until the `MEETING_STATUS_INMEETING` callback arrives, and only then call the getter. Test the returned pointer for `nullptr` before invoking any method on it.